`--aws-sigv4` is the cURL flag that signs a request to Claude Platform on AWS, and its value is `aws:amz:<region>:aws-external-anthropic`. For an endpoint in `us-east-2` that becomes:

```text
aws:amz:us-east-2:aws-external-anthropic
```

Temporary credentials, such as those from IAM roles, SSO or STS, additionally need the `x-amz-security-token` header. With long-term IAM user credentials the header is omitted. SDK clients make this choice automatically from the credential source.